A channel's Bundles in Claude Tag are usable, through Claude, by the members of that Slack channel. A Bundle is a named set of access such as credentials, repositories and connectors. Because channel membership is what opens it up, attach a sensitive Bundle only to private channels. A workspace attachment is broader still, since it extends to the workspace's channels, both public and private. This applies to attachments made with the Claude Tag API, a beta for Claude Enterprise organizations only.